The ARAG Spain connector for Claude, listed in the Claude marketplace as ARAG Spain Insurance Products, brings three things together, according to its listing. These are product information approved by ARAG, guided qualification, and access to ARAG pricing services. The listing states that the combination is there so that answers "remain grounded in official information."